Giving a Managed Agents session a readable label such as "Order #1234 inquiry" needs no platform-specific payload. Whether curl targets `api.anthropic.com`, Claude Platform on AWS or Google Cloud (Anthropic managed), it passes identical data:

```bash
-d '{"title": "Order #1234 inquiry"}'
```

Only the address, credentials and workspace handling around that body vary. The field doing the renaming is `title`, an optional parameter of the beta Update Session operation, `POST /v1/sessions/{session_id}`.